A platform engineer's Claude Code mod lists hundreds of services in a pane. As the list grew, the drawing stopped working, and a line containing `ui.render (Pane) refused:` appeared.

On v2.1.307 and later, `ui.render (<site>) refused:` means the tree drawn at that render site, the place in the interface being drawn, is over a size limit. The debug log line `ui.render (<site>): the chain settled on a tree that does not validate` means the same. Each names the site, followed by the reason.

The fix is for the `ui.render` hooks that draw at that site to return smaller trees, so he trims his own and asks other authors to trim theirs. The start of the transcript line matters: when it begins with `hooks`, more than one loaded mod has a `ui.render` hook for the site, and he checks every one of those trees.